**Give me the checklist: moving off Claude Models on Google Cloud (Anthropic managed) onto the Google-run version.**

The move to Claude Models on Google Cloud (Google managed) has five steps:

1. Set up access, confirming that your project and the identity making the calls meet the requirements.
2. Install the SDK package that provides the Google managed client.
3. Replace the import and the code that creates the client.
4. Check your model IDs, and check that none of the features you use are unsupported on the Google managed offering.
5. Run a test request, then run your own code.

One more item comes before the cutover. Google Cloud manages rate limits for the Google managed offering, so read about them before you shift production traffic.